**Deciding what to write in a Claude Code skill**

Before filling in a `SKILL.md` for Claude Code, ask how the skill will be invoked, since the answer guides what belongs in it. Nothing restricts the instructions the file can hold, but they tend to fall into two groups. If you want Claude to bring some knowledge to whatever it is currently working on, you are writing reference content. If you want Claude to carry out ordered steps for a particular action, you are writing task content.